A surgeon is planning a study in which each patient counts as a success or not at 6 months. He expects 60% success in the comparison group and 75% in the treated group, and he needs to know how to enter those figures.

A success rate is a binary endpoint. For a binary primary endpoint, Step 4 of the clinical-trial-protocol skill in Anthropic's life-sciences repository has Claude ask for the expected proportion in the control group and the expected proportion in the treatment group. Each is given as a number from 0 to 1, so he enters 0.60 for control and 0.75 for treatment. The prompt displays figures based on similar trials from the skill's Phase 1 beside each question.

Claude also asks him to choose superiority (the intervention is better than control, the default) or non-inferiority (it is not worse than control).